Check an MCP tunnel plan for Claude Enterprise against these conditions. The deployment can receive a setup token and reach `api.anthropic.com`. The certificate authority (CA) key is allowed to be in the deployment. Neither `kubectl apply` nor Kustomize does the deploying. No CA needs to be shared among several clusters. When all four hold, go with a setup token. When even one fails, the install calls for your own certificates.